**Q: My understanding is that the MCP Governance Working Group is the standing forum where contested governance decisions get hashed out. Correct?**

Not today. The charter of the Model Context Protocol's Governance Working Group describes that role as an aspiration: over time, the group hopes to evolve into a standing consultation forum for contested governance decisions. A second, longer-term aspiration is to support representative community participation in the broader MCP organization. Neither is a current role. What the group does now is refine, document, and steward MCP's governance processes and community values, provide one home for revising governance documentation, and surface community concerns to Core Maintainers in an advisory, non-binding capacity.